**The `client.Beta.DeploymentRuns` service in the Anthropic Go SDK**

`client.Beta.DeploymentRuns` is a beta service for reading deployment runs, separate from `client.Beta.Deployments`. It has just two methods. `Get` takes a `deploymentRunID`, calls GET /v1/deployment_runs/{deployment_run_id} and returns `*anthropic.BetaManagedAgentsDeploymentRun`. `List` takes no positional ID, calls GET /v1/deployment_runs and returns `*pagination.PageCursor[anthropic.BetaManagedAgentsDeploymentRun]`. Each method also returns an error.

```go
// query:  anthropic.BetaDeploymentRunGetParams
// params: anthropic.BetaDeploymentRunListParams
run, err := client.Beta.DeploymentRuns.Get(ctx, deploymentRunID, query)
page, err := client.Beta.DeploymentRuns.List(ctx, params)
```